`claude project purge [path]` is a command added in Claude Code 2.1.126. It deletes all the state that Claude Code, Anthropic's agentic coding tool for the terminal, holds for a project: transcripts, tasks, file history and the config entry. The command supports four options: `--dry-run`, `-y/--yes`, `-i/--interactive` and `--all`.

```bash
claude project purge [path]
claude project purge --dry-run
```